# Two questions behind every Claude API speed-up: the bill and the answers

Any change meant to cut the time per completed task on the Claude API can be examined along two independent lines. One asks what happens to spending. The other asks what happens to the model's output. Confusing the two, or reporting only part of the first, produces misleading conclusions.

Consider the phrase "adds no cost". It settles the spending question and leaves the output question entirely open. A team that shortens its prompt may pay nothing extra, yet it has altered what the model sees, and only an eval (the project's quality test) can show whether the answers held on that workload. For this reason the words "free" and "safe" are out of place before the eval has run. What can honestly be said about a low-risk change is that it is the one "least likely to change the answers", followed by the check that would confirm or refute this.

The spending question has its own trap, known as leading with the paid lever. A lever is a change that may reduce the wait; a paid one also increases cost. Suppose a team applies several changes that add no cost, then adds a paid one, and reports only the final, faster and dearer configuration. The reader cannot tell whether the money bought most of the improvement or very little of it, because the contribution of the other changes is hidden. Placing the best result at no more than today's cost next to the paid result removes the ambiguity.

Anthropic publishes a cookbook on the subject, titled "Latency optimization on the Claude API", at https://platform.claude.com/cookbook/latency-optimization-latency-optimization.